Readers of a generated brand guideline can see each section's confidence level in its header, written in parentheses after the section name:

```markdown
## Voice Attributes (Confidence: High)
[content]
```

A Medium or Low rating comes with something extra, namely a short note giving the reason confidence is limited and describing what would raise it. Claude receives these presentation instructions from the guideline-generation skill of Brand Voice, the Tribe AI plugin for Claude Cowork.